**Free-text values in `answers` (Claude Agent SDK)**

The `answers` object for `AskUserQuestion`, the Claude Agent SDK tool through which Claude asks clarifying questions, normally maps each question's text to the `label` of the selected option. If your application supports free-text input, the value is the user's custom text instead. The key stays the `question` text. In Python, for a user who typed a format of their own:

```python
"answers": {
    "How should I format the output?": "A numbered checklist",
}
```